**Model problem or prompt problem?**

To learn whether a weak result comes from the model or from the prompt it was given, open the failed test cases and read them. The number alone cannot separate the two causes, since it tallies failures without explaining them. In the August 2026 demo for the fictional consultancy Meridian, Claude Haiku 4.5 scored 84%, and the failures showed that the prompt had left something out. Claude Academy's Introduction to Evals course uses this case to show the limits of an eval score.